Three files come out of your certificate system when you issue the proxy's certificate for a Claude Enterprise MCP tunnel yourself. `ca.crt` is the certificate of a self-signed root certificate authority (CA) that serves the tunnel alone and satisfies every CA certificate requirement. `tls.crt` and `tls.key` are issued directly from that root and satisfy every server certificate requirement. Producing them covers the first two steps of "Your own server certificate".